**Where do I start if I want a ZAK token for a Zoom bot? Is there something I need first?**

You need an OAuth access token first. A ZAK token (Zoom Access Key) authenticates a bot as a specific Zoom user, and the bot authentication reference in the Zoom plugin from Anthropic's knowledge-work-plugins repository gives this request as step 1 of getting one:

```bash
curl -X POST "https://zoom.us/oauth/token" \
  -H "Authorization: Basic {BASE64(client_id:client_secret)}" \
  -d "grant_type=authorization_code&code={auth_code}&redirect_uri={redirect_uri}"
```

The call is a `POST` to `https://zoom.us/oauth/token`. Its `Authorization` header uses Basic authentication with your client ID and client secret joined by a colon and Base64-encoded. The body sets `grant_type=authorization_code` and supplies your authorization code and redirect URI. The access token you obtain is then used in step 2 to request the ZAK token.